"We only paste the zoning handbook once, in the first message," says a developer whose agent prepares building-permit applications through the Claude API. A typical application needs 40 turns, and she cannot see why one pasted handbook weighs so heavily on the bill.

It is pasted once but transmitted 40 times. An agentic task resends its growing history on every turn, so the opening turn, handbook included, travels with request 1, request 2 and every request up to 40. The system prompt and tool definitions repeat the same way.

Prompt caching addresses this by repricing the repetition. Once the handbook is cached, later requests still include it, but those tokens bill at the cache-read rate of the model in use instead of base input. That rate is a small fraction of base input and varies by model, so she looks it up on the Pricing page.